Two Claude API workloads with the same share of cached input can save different proportions of their input spend if they run on different models. The cause is that the discount on already-cached tokens is set per model. It is always a small fraction of base input pricing, but quoting a single universal number for it would be wrong. This model-specific price is the prompt cache-read rate, and the Pricing page gives the value for each model.